Priya runs a small tutoring business and has downloaded a compressed file she needs to turn into a program that sits in her online lessons from a Linux server. She wants to know the very first command to type.

The session-join example for the Zoom Video SDK on Linux, part of the partner-built Zoom plugin in Anthropic's knowledge-work-plugins repository, begins its build by unpacking the SDK archive and stepping into the folder it produces:

```bash
tar -xf zoom-video-sdk-linux_x86_64.tar.xz
cd zoom-video-sdk-linux_x86_64
```

The later steps in that example use relative paths such as `samples/qt_libs/Qt/lib/` and `lib/`, so they are run from inside `zoom-video-sdk-linux_x86_64`. Once Priya is there, she moves on to copying the Qt5 libraries and then building with CMake.